**`budget_reached` preserves the session's work**

`budget_reached` is the `stop_reason` reported when a Claude Managed Agents (beta) session hits its spend cap, the session budget. The session goes idle and is not terminated. Its history and sandbox are preserved as they are for any other idle session, and changing or removing the budget resumes the work that the budget paused.